A portfolio manager at a long-only fund wants Claude's analysis to rest on the same live prices and earnings forecasts that his team already takes from its data vendor, FactSet, instead of figures pasted in by hand.

The FactSet MCP connector is what Anthropic announced for this. It is one of two new MCP connectors, links that give Claude direct access to institutional data platforms, introduced in "Cowork and plugins for finance". The FactSet connector brings real-time market data, fundamental analysis, earnings estimates and research insights into Claude. Anthropic describes its purpose as enhancing financial analysis and investment research workflows with "trusted, institutional-quality data." To set it up, the manager's firm visits the connector directory in Claude's settings, where admins can authorize the connection and bundle it into plugins for their teams.